**Code review: a Claude Code hooks setup**

This review covers two hook scripts (shell commands that Claude Code runs at lifecycle events) and the author's shell profile.

**1. `PreToolUse` script output**

```json
{"permissionDecision": "deny"}
```

*Reviewer:* This field is at the wrong level. `permissionDecision` must go inside `hookSpecificOutput`, and the same is true of `additionalContext`. At the top level the JSON parses fine, so Claude Code ignores the field without reporting an error, and your deny never applies. You can see it yourself: start with `claude --debug` and search the debug log for `Hook JSON output had unrecognized keys`, which shows the fields that were ignored.

**2. `Stop` script**

```bash
#!/bin/bash
INPUT=$(cat)
# ... rest of your hook logic
```

*Reviewer:* Nothing here checks whether this hook already made Claude continue. Parse `stop_hook_active` from the input and exit early when it is `true`. Add this directly after the `INPUT` line:

```bash
if [ "$(echo "$INPUT" | jq -r '.stop_hook_active')" = "true" ]; then
  exit 0  # Allow Claude to stop
fi
```

**3. `~/.bashrc`**

```bash
echo "Shell ready"
```

*Reviewer:* An unconditional `echo` can end up on stdout in front of a hook's JSON when the profile gets sourced. Restrict it to interactive shells, in `~/.bashrc` or `~/.zshrc` alike:

```bash
if [[ $- == *i* ]]; then
  echo "Shell ready"
fi
```

`$-` contains the shell flags and `i` marks an interactive shell. Hooks run non-interactively, so they skip the line.